Delivering a single campaign-driven Zoom Virtual Agent bot flow on the web and in native mobile wrappers takes the skills `virtual-agent` plus `contact-center`. A Contact Center app that must handle engagement events and multi-engagement state takes `contact-center` plus `zoom-apps-sdk` instead. Both mappings belong to the `zoom-general` skill of the partner-built Zoom plugin for Claude, in the anthropics/knowledge-work-plugins repository. It names them Virtual Agent Campaign Web and Mobile Wrapper and Contact Center App Lifecycle and Context Switching.